**Q: I own our Claude organization and the on-call team wants Claude in Slack for the On-Call Kit. What exactly falls to me?**

The On-Call Kit's TAG-SETUP.md lists five Owner-only steps for Claude Tag (@Claude in Slack channels), all done at claude.ai/admin-settings/claude-tag:

1. Pair the Slack workspace with the Claude organization.
2. Create Claude Tag's identity and its access bundle, meaning its own service-account credentials.
3. Attach connections to the tools the kit needs.
4. Scope the bundle to the on-call channel, and to the workspace too if you want that.
5. Fund the usage balance and set a spend limit for the pilot.

An Admin can view this setup but cannot complete it.